The maintainer of a recipe chatbot wants to adjust output settings for one turn in the middle of a conversation. Her first attempt, a system message with nothing in it, is refused by the API.

The Claude beta Messages API describes these settings with `BetaSystemMessageOutputConfig`, the per-message output configuration on an input message with `role:"system"`. Its fields apply per turn. One setting is excluded: `format` remains top-level only, so she cannot change it from inside a system message.

The refusal follows from a rule about empty messages. An empty `{}` as the `output_config` is accepted when the message carries content. A message that has neither content nor any `output_config` fields is rejected. To fix her request, she gives the system message some content, sets at least one `output_config` field on it, or does both.